In a fantasy role-playing game, an innkeeper character tells players the history of the region. The dialogue box has no Markdown renderer, so any asterisks or pound signs (Markdown's symbols for emphasis and headings) appear on screen as stray characters. The studio's prompt to Claude says, "Do not use markdown in your response," and the writers want firmer control.

One particularly effective way to steer output formatting on current Claude models, including Claude 4.6 and later models and Claude Haiku 4.5, is to tell Claude what to do instead of what not to do. The studio swaps the prohibition for a description of the text it wants. In Python, with Claude Opus 5.6:

```python
client = anthropic.Anthropic()

message = client.messages.create(
    model="claude-opus-5-6",
    max_tokens=1024,
    system="You are the innkeeper. Your response should be composed of smoothly flowing prose paragraphs.",
    messages=[
        {"role": "user", "content": "What happened to the old bridge?"}
    ],
)
```